# Support Thread: "Cache Hits Drop Halfway Through Our Claude Tool Loop"

**Developer:** Our deployment agent runs `claude-opus-4-8` on the Claude API. The first request uses one `thinking` setting for planning. When we return the tool result we send a different setting, because that's a new user message. Nothing errors, but cached messages miss and the reply has no thinking.

**Support engineer:** The user message that holds your tool results doesn't start a new turn. The entire loop, from the user's input to Claude's full response, counts as one assistant turn, and a turn runs with one thinking setting.

**Developer:** Then why isn't the request rejected?

**Support engineer:** A change between a tool call and its result isn't treated as an error. The API serves that request with thinking off, and it can strip thinking blocks that would otherwise leave the turn invalid. The same change causes the cache misses on your messages.

**Developer:** What's the fix?

**Support engineer:** Send the same `thinking` value on every request until Claude finishes its answer. Apply the new value to the next turn.

**Developer:** Done. The misses are gone, but some tool-result replies still contain no `thinking` block, even at effort `max`.

**Support engineer:** That part is expected. Claude decides per request whether thinking is needed. The opening request after user input typically carries most of the reasoning, and one that only handles tool results can go without it at any effort, including `xhigh` and `max`. To learn whether Claude thought on a particular request, check the response for `thinking` blocks.